More than 100 AI applications a day, built across more than 40 languages, is one result listed in an Anthropic customer case study. The study states the figures as 100+ and 40+ and describes the code generation as production-quality. The company that helped its users reach this volume with Claude was ChatAndBuild, the no-code development platform.